**Fine-grained PATs and the MCP Registry**

A fine-grained GitHub Personal Access Token (PAT) is bound to a single resource owner. When it is used to publish to the official Model Context Protocol (MCP) Registry, currently in preview, it can see only the organization it was created for. Even with the required Organization permissions → Members → Read-only permission, such a token does not reveal the publisher's role in any other organization, so it needs to be created for the organization whose `io.github.<orgname>/*` namespace is the target.